Safety classifiers run on Claude Fable 5.2 and can decline a request. The API doesn't signal this with an error status: the declined request returns HTTP 200. Two parts of the response carry the information. The first is `stop_reason: "refusal"`, which marks the request as declined. The second is the `stop_details` object, which names the policy area that fired.